**Seeing a `pending` request is not the same as deciding it**

With `read:compliance_org_data` and the Compliance API on, a Compliance Access Key can view the `pending` connector requests of a Claude Enterprise organization through the Admin API's beta Connectors API (unavailable with HIPAA readiness enabled). It can't go further. Approving or denying those requests is beyond it, and so is setting or lifting a block on requests. A tool that needs to act must switch to an Enterprise Admin API key holding the write scope for connector requests.